The "Look Back" phase closes `solver_heuristics.md`, the heuristics file for solver subagents in Anthropic's math-olympiad plugin, and it applies once a proof has been found. It asks four questions. Does the result check on small cases such as n=3? Can it be proved differently, given that a second proof is a verification and is often shorter? Is the bound tight, since failing to find an extremal case suggests it may be loose? Which hypotheses were actually used, since the real theorem may be stronger?